An empty CloudTrail search doesn't settle why an AWS role failed in Claude Tag's federated agent access. Claude may have reused credentials from a previous sign-in, which leaves no new event, although a reason stating that the sign-in was refused points to an AWS refusal even without one. The search must also cover US East (N. Virginia) or use a multi-region trail. For an `injection failed` error, the event to find there is the role's `AssumeRoleWithWebIdentity`.